**Many connected services, few used at once**

Sofia has hooked Claude Code up to her database, her issue tracker and a chat service. Most days she touches just one of them, and she worries that the definitions of dozens of unused tools fill up her session.

These connections are MCP servers, which link Claude to external services and tools. At session start, Claude Code loads the tool names and server instructions from connected servers. The full JSON schemas are deferred until Claude needs a specific tool.

Tool search is on by default, so idle MCP tools consume minimal context, and Sofia doesn't have to enable anything. When she asks a database question, the schema of the tool that Claude needs gets loaded, and the schemas of her unused tracker and chat tools remain deferred.